**Checking eligibility for API-managed retries**

Before relying on the platform to retry refusals on another model and send back a single response, confirm the platform, the model and the header. The platform must be the Claude API or Claude Models on Google Cloud (Anthropic managed), both in beta. The supported models are `claude-mythos-5-2`, `claude-mythos-5-1`, `claude-fable-5-2`, `claude-fable-5-1`, `claude-fable-5`, `claude-sonnet-5-6`, `claude-sonnet-5-5`, `claude-opus-5-6`, `claude-opus-5-5` and `claude-opus-5`. The beta header is `server-side-fallback-2026-07-01`, and the feature it belongs to is server-side fallback.